A company that reaches Claude through Amazon Bedrock, including bedrock-runtime, or through Claude Platform on AWS can have its own documents cited with a stable, non-beta feature. So can one using the Claude API, Microsoft Foundry, or Claude Models on Google Cloud, whether Anthropic managed or Google managed. The feature is ZDR-eligible (zero data retention), subject to restrictions for Covered Models. It is search results, which works through `search_result` content blocks.